**Managing saved creatives from the terminal with QuickDesign**

Removing a saved design with the QuickDesign CLI archives it: `delete <id>` only sets `isArchived = true`. Browsing is done with `list`, which orders designs newest first and accepts `--limit`, `--offset`, `--category`, `--assets-only` and `--archived`. One design's full row comes from `get <id>`, and its image or video is written to disk by `download <id> -o <path>`. These make up the `design` group, which talks straight to PostgREST using the user's JWT, with row-level security (RLS) scoping access to that user, and needs the Supabase key `QUICKDESIGN_SUPABASE_ANON_KEY`.